The `type` field on each entry of the `updates` array in a `platform_workspace_updated` activity says which workspace field changed. These activities come from `GET /v1/compliance/activities` in Anthropic's Compliance API. The field takes one of twelve values: `allowed_inference_geos`, `default_inference_geo`, `display_color`, `external_key_config_id`, `inference_data_retention`, `max_api_key_age_hours`, `max_api_keys`, `max_members`, `max_oauth_apps`, `name`, `tag_count` or `unspecified`. The old and new values sit beside it in `previous_value` and `current_value`.